A nonprofit has stopped using its email marketing vendor. Its volunteer sysadmin, Dana, wants Claude Tag sessions cut off from that vendor and wonders whether removing the stored login also cancels the key itself.

Delete Bundle Credential removes a credential from a Claude Tag Bundle, which holds credentials for the sessions that use it:

```
DELETE /v1/organizations/claude_tag/bundles/{bundle_id}/credentials/{credential_id}
```

The call deletes the credential and the access to hosts that it gave. Claude Tag stops sending the credential within about a minute, so the cutoff may not be instant. Deleting does not revoke the secret at the service, so if Dana wants the key cancelled, she has to revoke it with the vendor as a separate step. A deletion cannot be undone, so she confirms the `{credential_id}` before she sends the request.